**Which models can I use for app-triggered conversation summaries on Anthropic's own API? Is it generally available?**

The feature is called on-demand compaction: you send the `compaction` parameter and Claude returns a summary block. On the Claude API it is in beta through the Messages API, with the header `compact-2026-09-04`. These models support it:

- **Fable:** Claude Fable 5.2, Fable 5.1, Fable 5
- **Mythos:** Claude Mythos 5.2, Mythos 5.1, Mythos 5, Mythos Preview
- **Opus:** Claude Opus 5.6, Opus 5.5, Opus 5, Opus 4.8, Opus 4.7, Opus 4.6
- **Sonnet:** Claude Sonnet 5.6, Sonnet 5.5, Sonnet 5, Sonnet 4.6
- **Haiku:** Claude Haiku 5.5

Other platforms have their own model lists, so don't assume this one carries over to a cloud provider.